# Troubleshooting: Claude Code auto mode says "this session isn't eligible"

**Symptom.** While in auto mode, where a classifier checks actions before they run, Claude Code shows:

```text
We're changing auto mode to no longer charge for classifier requests in Claude Code. However, this session isn't eligible.
```

The message means the server's checks aren't reaching the session, so Claude Code is making classifier requests itself. People on a Pro, Max, Ultra, or Team plan never see it.

**Confirm the state.** Run `/status` at the Claude Code prompt in the auto mode session and read the **Auto mode server** row. `Enabled` means the server's checks are deciding the session's actions. `Disabled` means the session has fallen back.

**Cause 1: an LLM gateway or proxy.** An intermediary that strips or rewrites request headers, drops request fields it doesn't recognize, or edits responses breaks the exchange. Either the request for checks never gets to the server, or the results never get back to Claude Code. If the configuration or the responses identify the gateway, the notice names it.

**Cause 2: rollout.** Whether a platform or region performs server-side checks depends on that platform's rollout. If nothing sits between Claude Code and the API and the notice keeps coming back, the likely explanation is that the checks haven't reached your platform, region, or credential yet. Contact support or your company's admin to confirm, or report it with `/feedback`.

**Related symptom: denials with no verdict.** A gateway that cuts responses short, or rewrites the check results into a form Claude Code can't read, doesn't trigger the notice. Actions are denied with no verdict instead.